# Four misconceptions about the MCP Events extension

SEP-3415 (created 2026-10-05, status Final) defines Events, a Model Context Protocol extension for subscribing to upstream happenings by name and arguments. The corrections below rest on the design as accepted. Later protocol changes appear in the current specification.

**"Events are resource subscriptions with extra options."** The proposal chose a separate `events/*` primitive. An MCP resource is content-addressed, meaning that a URI maps to a representation, and it has no parameters or cursors. Whether resource subscriptions get folded into events at some later point remains an open question.

**"`events/stream` is suitable for audio, video or a firehose feed."** Multimedia and high-throughput streams fall outside the extension. Their transport, framing and backpressure needs are fundamentally different, while Events targets rates at human and automation scale. A primitive for media would arrive as its own proposal.

**"A dedicated stream method means writing stream handling from scratch."** Although push delivery uses `events/stream` and not a `subscriptions/listen` filter, it keeps the conventions of `subscriptions/listen`. A confirmation is sent first, `io.modelcontextprotocol/subscriptionId` appears on every notification, and a graceful close returns an empty result. SDKs can therefore share the machinery between the two.

**"Events has no footprint in `subscriptions/listen`, so any filter field name is free."** The `eventsListChanged` field of the `subscriptions/listen` notification filter is reserved for the Events extension. The label `io.modelcontextprotocol/events` is reserved for it too, so neither should be given another meaning in a custom extension.